Deactivating a Compliance Access Key does not remove it from view. It stays listed with `is_active: false`, so keys that previously had access can still be reviewed. The record gives the key's `name`, `scopes`, `created_at`, `expires_at`, an `id` such as `apikey_01Hx7k2mP9nQ4rS6tU8vW0xY`, a `type` of `compliance_api_key`, and `created_by_id`, which holds the creating user's ID or `null`. No secret value is ever returned. Anthropic's Compliance API places these records in the `api_keys` array of the effective organization settings response.